The `stream` argument of `client.messages.create(...)` is written out as `False` in the deployment code of Anthropic's Python ticket classifier for the Claude API, so the response isn't streamed. This fits how the reply is used: the function takes the finished text and extracts the one-sentence summary and the intent label from it at once.

```python
message = client.messages.create(
    model="claude-haiku-5-5",
    max_tokens=2048,
    output_config={"effort": "low"},
    messages=[{"role": "user", "content": classification_prompt}],
    stream=False,
)
```